Bolna is a voice AI platform used to build and run agents that handle phone calls. On the Claude marketplace, the platform has a connector listed under the name bolna. Adding it to Claude lets a user manage their Bolna voice AI agents, and also look back over call history and read transcripts, all from within Claude. The listing sums this up as "Manage Bolna voice AI agents and review call history and transcripts from Claude."